An agent toolset with no permission policy runs its calls unchecked under the usual Claude Managed Agents (beta) API default, `always_allow`. One platform treats the omission differently. There, the server evaluates each call from an agent toolset or MCP toolset that arrived without a policy, because the toolset is given `auto`. If `auto` isn't available, every call waits for approval under `always_ask`. That platform is Amazon Bedrock.